The cost total printed by a test script for a Claude-powered email-drafting tool came in below the actual bill. The developer traced the gap to cases where Claude replied normally and the grading step crashed afterward. Those attempts were logged as errors with only a message attached.

Billed-but-failed spend is still spend. In a Claude app eval, such attempts go to the errors sidecar, `errors.jsonl`, a file with one line per attempt that failed before producing a scorable output. When the call completed, that error row should carry the attempt's `model` and `usage`, together with its failure class and retry count.

Any spend accounting then includes the `usage` on those error rows as well as the usage on scored rows in `results.jsonl`, so completed calls that never earned a grade still show up in the total.